**Time limits for MCP server sign-in in Claude Desktop**

Two limits apply to browser sign-in for managed MCP servers: 30 minutes and 120 seconds. The 120-second limit covers any sign-in launched from a test in the in-app configuration window, whatever the version. It also covers user sign-ins before Claude Desktop 20.3155.0, which begin with **Connect** under **Plugins > Your plugins > Show all**. From 20.3155.0 on, the user has 30 minutes after opening **Plugins** and clicking **Add** beside the server under **From your organization**. The browser stays closed until the user clicks, and a stored token lets the server connect at launch without this step.